A recipe app's prototype reached Claude in Amazon Bedrock through the standard `Anthropic` client, a changed base URL and a bearer token. In production the app will hold AWS access keys instead, and the developer is hunting for where to put them on that client.

The standard client, when pointed at the `bedrock-mantle` endpoint (Bedrock's Messages API endpoint for Claude), authenticates with bearer tokens and nothing else. Signing requests with SigV4, the AWS signature scheme, takes the Mantle client for the language:

- Python and TypeScript: `AnthropicBedrockMantle`
- C#: `AnthropicBedrockMantleClient`
- Go: `bedrock.NewMantleClient()`
- Java: `BedrockMantleBackend`
- PHP: `MantleClient`
- Ruby: `Anthropic::BedrockMantleClient`
- Rust: `bedrock_mantle::Client`

In TypeScript, the replacement is:

```typescript
import { AnthropicBedrockMantle } from "@anthropic-ai/bedrock-sdk";

const client = new AnthropicBedrockMantle({ awsRegion: "us-east-1" });
```

Its AWS credential chain includes `AWS_ACCESS_KEY_ID`, `AWS_SECRET_ACCESS_KEY` and `AWS_SESSION_TOKEN`. A leftover `AWS_BEARER_TOKEN_BEDROCK` variable takes priority over that chain.